**Q: I assumed the only way to call Claude was one live request at a time, at full price. Our overnight translation run doesn't need instant replies. Is there another route from Java?**

There is. The Message Batches API takes ordinary Messages API requests, processes them asynchronously, and charges 50% of standard prices. Asynchronous means you submit the work now and collect the answers later, so it fits jobs like yours where nobody is waiting on the response.

The HTTP endpoint is `POST /v1/messages/batches`. In the Anthropic Java SDK, the entry point is `client.messages().batches()`, where `create(...)` submits a batch, `retrieve(...)` checks its status, and `resultsStreaming(...)` returns the outputs. Plan for the wait: most batches complete within 1 hour, and the maximum is 24 hours.